**M365 MCP Server for Claude** and **M365 MCP Client for Claude** are the two apps that represent Claude's Microsoft 365 connector in Microsoft Entra. Both are found under **Enterprise applications** in the Microsoft Entra admin center, where an administrator manages them, for example to limit who can connect. If **M365 MCP Server for Claude** doesn't show in the list, remove the application type filter.